**Q: I'm taking an app modeled on the Claude Agent SDK Simple Chat App toward production. Is there a reason not to run the agent alongside my web server?**

Yes, and the reason is security. For production use of an app like the Simple Chat App demo, consider moving the Claude Agent SDK into a separate container or service. The agent has access to tools like Bash, file system operations and web requests, so it can run shell commands, work with files and reach the network. Giving the SDK its own container or service provides better security isolation for those capabilities.

The Simple Chat App is an example for demonstration purposes, and isolating the Agent SDK is the first of its four listed production considerations.